# Questions about exporting every row from List Effective Spend Limits

These answers concern `GET /v1/organizations/spend_limits/effective` in the Claude API, which lists members' effective spend limits and period-to-date spend. It is limited to Claude Enterprise organizations; Claude Console organizations are unsupported.

**I asked for `limit=50` and received 90 rows. Is that a bug?**
No. Pages are measured in members. One member can have several period rows, and those are never divided between pages. `limit` defaults to 20 and accepts 1 through 1000.

**How does a script walk the whole list?**
It passes each response's `next_page` cursor, untouched, as the `page` query parameter of the next request. The field is an opaque string or null. In Python with the `requests` library:

```python
import os
import requests

url = "https://api.anthropic.com/v1/organizations/spend_limits/effective"
headers = {
    "anthropic-version": "2026-10-21",
    "Authorization": "Bearer " + os.environ["ANTHROPIC_API_KEY"],
}
params = {"limit": 1000}
rows = []
while True:
    body = requests.get(url, headers=headers, params=params).json()
    rows.extend(body["data"])
    if body["next_page"] is None:
        break
    params["page"] = body["next_page"]
```

**Why might reading `row["actor"]["user_id"]` fail?**
The `actor` is not always a person. A `scoped_api_key_actor` represents a scoped Admin API key working on behalf of the organization and is identified by `scoped_api_key_id`. The fields `user_id`, `name`, `email_address` and `deleted` belong to `user_actor`.

**The export has blank names and emails. Were those accounts deleted?**
Not necessarily. Both fields are null for deleted accounts and also for unavailable ones, and `name` is null for a user who has set no name. Look at `deleted`: it is true when the underlying account was deleted and at no other time.